Rosa's museum audio guide app answers visitor questions from exhibit write-ups through the Claude API. She pastes a background note at the top of each write-up, such as which gallery the text belongs to, and those notes now show up among the quoted passages.

A document's `context` field is the place for them. In the citations feature, which returns references to the supplied text behind an answer, `context` holds additional information about a document. Claude can use it while generating the response, but its content is not available for citation. Rosa moves the note out of the document text. In the Anthropic Python SDK, with `writeup` holding the exhibit text:

```python
document = {
    "type": "document",
    "source": {"type": "text", "media_type": "text/plain", "data": writeup},
    "title": "The Clockmaker's Workshop",
    "context": "This write-up describes an exhibit in the East Gallery.",
    "citations": {"enabled": True},
}
```

Anything visitors should see quoted has to stay in the document text itself.